# Questions and answers: moving a Zoom Video SDK app from Qt to GTK on Linux

These answers draw on "SDK Wrappers and GUI Integration", a guide in the partner-built Zoom plugin in Anthropic's knowledge-work-plugins repository.

**What changes in threading?**
The guide describes Qt's approach as signals/slots plus QMetaObject. Its Qt example updates the video widget safely from an SDK callback this way:

```cpp
QMetaObject::invokeMethod(m_videoWidget, [this, frame]() {
    m_videoWidget->updateFrame(frame);
}, Qt::QueuedConnection);
```

For GTK, the mechanism it names is the Glib main loop plus idle callbacks.

**How does CMake locate the libraries?**
The Qt example calls `find_package(Qt6 COMPONENTS Core Widgets REQUIRED)` and `find_package(ALSA REQUIRED)`. The GTK example goes through pkg-config instead, loading it once and then checking three required modules:

```cmake
find_package(PkgConfig REQUIRED)
pkg_check_modules(GTKMM REQUIRED gtkmm-3.0)
pkg_check_modules(SDL2 REQUIRED sdl2)
pkg_check_modules(ALSA REQUIRED alsa)
```

ALSA, used for audio, is needed in both builds. In the GTK build it is found as the pkg-config module `alsa`, next to `gtkmm-3.0` for the interface and `sdl2` for video rendering.

**Where can the two versions be studied side by side?**
The guide links a sample for each toolkit under the GitHub account tanchunsiong. The Qt one is `videosdk-linux-qt-quickstart` and the GTK one is `videosdk-linux-gtk-quickstart`.

**Is there an equivalent for Windows?**
A third repository under the same account, `videosdk-windows-dotnet-desktop-framework-quickstart`, is the guide's sample for Windows C#.